Engineers at an appliance maker generate long repair manuals from a Go command. It stops with `streaming is required for operations that may take longer than 10 minutes`. Someone added a 30-minute deadline to the context, and the error stayed.

A context timeout has no effect on this check in the Anthropic Go SDK. Two fixes work. The recommended one is to stream the response by calling `client.Messages.NewStreaming()`. The alternative is to pass `option.WithRequestTimeout()` directly to the client or to the request:

```go
client := anthropic.NewClient(
	option.WithRequestTimeout(30*time.Minute),
)
```

Any non-zero value silences the error, so the value must be chosen to be long enough for the manual to finish. This route has weaknesses. An idle connection to the Claude API can still drop, and the default HTTP client still waits at most 10 minutes for the response headers.